List code artifacts is the Compliance API endpoint that lists Claude Docs documents for Claude Enterprise organizations. Each such document has `artifact_type` set to `claude_docs`. Its `versions` list is empty, and its `published_version_id` is `null`. The documents are listed here separately from the file and artifact IDs found in chat messages.